**An undo button that leaves some files alone**

Ayodele's writing app has an "undo the agent's edits" button with a preview step. A user reported that after an undo, one chapter was unchanged and a newly created file was still there.

The button calls `rewindFiles()` in the Claude Agent SDK for TypeScript. Version 0.3.347 changed it to leave two kinds of file as they are: a file whose backup failed, and files created since. Both count in `skippedLinks`, and neither appears in a dry run's `filesChanged`.

The same version added `skippedForFailedBackup` to the result, also on dry runs. It gives how many files were left alone because a backup had failed. Ayodele's preview, which is a dry run, now warns the user when that number is above zero, and his wording no longer treats `skippedLinks` as a count of links only.